What building with Claude feels like from one day to the next is one of three topics listed for a session at Code with Claude. The other two are a game's underlying technical engine and the decisions made about its user interface and user experience (UI/UX). The session's description presents it as an honest account of a single founder, Spruik Co.'s Rye Smith, using AI to carry a complex, living game all the way from vision to shipped product. The game in question, and the subject of the session, is the football management title Manager 11.